An architect's office sees two charges tied to one drafting app: a monthly subscription from the app's maker and a drop in the office's prepaid Anthropic balance. The office manager wonders whether they are paying twice.

They are separate charges. The office uses linked billing, the beta feature that connects a Claude Console organization to a third-party app. Anthropic, not the app, bills the linked Claude usage, while any subscription the app charges is billed separately by the app.

Linked usage goes to the organization's prepaid balance or invoice. These can pay for it:

- Credit the organization has purchased (its prepaid balance)
- The invoice, if the organization is billed monthly
- Billing corrections from Anthropic
- Credits written into the organization's agreement

Some promotional credits can't be used, and Anthropic may update the list as its credit programs change.